After upgrading the working model in its energy-audit report agent to a much more capable one, a startup reruns its evaluation. Consulting a top model, which used to improve reports noticeably, now makes a smaller difference.

That matches how Claude's advisor tool (beta, header `advisor-tool-2026-03-01`) behaves. The tool pairs an executor, the model that generates most of the output, with a higher-intelligence advisor that offers a plan or course correction. Its appeal is quality close to what the advisor would reach working alone, while the bulk of token generation is billed at executor-model rates. The benefit shrinks as the executor's own capability approaches the advisor's.

Because results are task-dependent, the startup should compare the upgraded agent with and without the `advisor_20260301` tool on its own audits, then decide whether to keep it in the request's `tools`.